**Which connection string rules block startup after an upgrade?**

*My database string worked on the old self-hosted Claude Managed Agents release, so I figured it carries over. A colleague says to check it anyway. Check for what?*

Your colleague is right. Whichever release you upgrade from, the server starts only when every database connection string follows certain rules. Alongside rules on passwords and repeated URL values, check these:

- The host is named in the string, in its PostgreSQL service file, or in `PGHOST`.
- There is a single port, or one port for each host.
- The username contains no `:`.
- TLS is set with the `sslmode` parameter, not `ssl`.
- `channel_binding=require` is deleted if the login uses a token or any other method that isn't a SCRAM password.